`inferenceIdpOidc`, the managed Claude Code setting (v2.1.347 or later) for company-account sign-in to an LLM gateway, also determines which credential the gateway receives. In a session that uses company sign-in, Claude Code sends the gateway only the token from that sign-in. It does not send the developer's own API key, auth token, `apiKeyHelper` output, or claude.ai login.